**Finding a typo in a loaded Claude Code subagent's frontmatter**

Claude Code gives no error for a frontmatter field it can't recognize, so a misspelled top-level key in a subagent that loaded is easy to miss. On v2.1.296 or newer, the phrase `does not recognize or apply` in the debug log points to it. That log is at `~/.claude/debug/<session-id>.txt`. To use this check, launch Claude Code from your shell with the debug flag:

```bash
claude --debug
```